Reviewing the setup script for a customer-survey analyzer on Azure Kubernetes Service (AKS), an engineer spots `--audience api://AzureADTokenExchange`. He takes it for a placeholder and plans to swap in the ID of the app the team registered for Claude.

The value should stay. Entra Workload Identity on AKS involves two unrelated audiences. `api://AzureADTokenExchange`, passed to `az identity federated-credential create`, is Microsoft Entra's fixed audience for incoming Kubernetes service account tokens. It concerns the first hop, where the pod redeems its projected token with Entra.

The Claude API audience is the app registration created in the team's tenant. Its client ID appears as `aud` in the v2.0 token Entra issues, and it is the value for `audience` in the Anthropic federation rule, which matches token claims in Workload Identity Federation. That client ID does not replace the fixed audience on the federated credential.